**Work that suits a Claude Cowork project**

A Claude Cowork project, a workspace tied to one stream of work, fits several kinds of ongoing effort. A client or account is one: meeting prep, follow-ups and review drafts all happen inside the project. A recurring deliverable such as a monthly report or quarterly review is another, with each cycle held as a new conversation in the same project that builds on the last. A launch or initiative also fits, keeping briefs, decisions and status updates in one place until it ships.